**Isn't running Claude Fable 5.1 at `low` effort pointless? I'd expect a smaller model to be the cheaper choice every time.**

Measure it before ruling it out. At `low` effort, Claude Fable 5.1 is often competitive with Claude Opus and Claude Sonnet models on cost per task while scoring higher. That's "often," not always, so let your evals decide. The practical rule is to include it in the comparison wherever you'd otherwise run a smaller model at a higher effort level. More broadly, Claude Fable 5.1's capability gains over Claude Fable 5 appear across effort levels. They're largest at the higher settings, but they aren't confined to them.